Recovery from `transcript_read_server_busy`, the Compliance API 429 returned only by the local session messages endpoint, follows these steps:

1. Wait the number of seconds in the `retry-after` header.
2. Send the same request unchanged, with the same `page` value, or with no `page` if the original had none.
3. If the error returns, wait and retry in the same way.

When `retry-after` is absent, use exponential backoff that starts at 1 second and doubles up to 60 seconds. Should the error keep recurring across runs, contact your Anthropic representative and include the `request-id` response header.